`file_id` is the key inside a content block's `source` that names a file stored with the Claude Files API. In the Anthropic Ruby SDK its value is the `id` of the object returned by `client.files.upload`. The `source` also has a `type` of its own, set to `"file"`, which is separate from the enclosing block's `type`. These calls need SDK 1.64.0 or later and carry no beta header.

```ruby
require "pathname"

upload = client.files.upload(
  file: Anthropic::FilePart.new(Pathname("budget.pdf"), content_type: "application/pdf")
)

block = { type: "document", source: { type: "file", file_id: upload.id } }
```